**Why a token total misses the summarization call**

A usage tracker that adds up only top-level token counts will record nothing for a request that asked Claude to summarize the conversation, even though the call was billed. Such a request uses on-demand compaction, the beta Messages API feature enabled with the `compact-2026-09-04` header and `"compaction": {"type": "summarize"}`. Its response holds a summary block and no reply, which leaves top-level `input_tokens` and `output_tokens` at zero. An accurate count of what the conversation consumed comes from summing the entries in `usage.iterations`.